`IZoomVideoSDKDelegate` is the C++ interface that carries event callbacks for session events in the Zoom Video SDK for Linux. The API reference in the partner-built Zoom plugin (GitHub repository anthropics/knowledge-work-plugins) declares every one of its methods as a pure virtual function that returns `void`, so each declaration ends in `= 0`. The main SDK object, `IZoomVideoSDK`, registers a delegate through `addListener` and removes it through `removeListener`.

```cpp
class IZoomVideoSDK {
public:
    // Listeners
    virtual void addListener(IZoomVideoSDKDelegate* listener) = 0;
    virtual void removeListener(IZoomVideoSDKDelegate* listener) = 0;
};
```